**Fundraise Up for Organizations: An Overview**

Fundraise Up for Organizations appears among the plugins in the Claude marketplace, where an "Add to Claude" button lets a user add it. Its tagline reads "Turn your fundraising data into actionable insights, right in your AI chat."

Fundraise Up describes the product as a connection between an AI assistant and an organization's fundraising data. By the company's account, that link allows people to explore results, understand their donors and spot opportunities inside a conversation, with no need to export spreadsheets or move back and forth between dashboards.

Several kinds of analysis are named in the listing. Users can compare giving in one period against another, discover who their top supporters are, and track both recurring giving and retention. They can also see which campaigns, which countries and which traffic sources are driving donations.

The listing presents the plugin as working at more than one level of detail. A user might want only a quick fundraising pulse check, or might want to dig into the details. Fundraise Up frames the span of uses as running from a leadership briefing to a closer look at a single donation. In each case the method it suggests is the same: begin with a question, then build from there.